A team that built a warehouse-procedures assistant on the Claude Messages API is moving it to Managed Agents. Their old code placed procedure excerpts in the user's message and displayed footnotes read from the reply.

Both habits need review, because `search_result` blocks (your text packaged with a source and title) behave differently in Managed Agents. The only place Managed Agents accepts them is a tool result, whereas the Messages API also takes them directly in a user message. The team should therefore return the excerpts from a tool, with `citations.enabled` set to `true` in every block:

```json
{
  "type": "search_result",
  "source": "kb://forklift-check",
  "title": "Forklift Pre-Shift Check",
  "content": [{"type": "text", "text": "Test the horn and brakes first."}],
  "citations": {"enabled": true}
}
```

The footnote display is affected too. In Managed Agents, `agent.message` events carry no citations, so the interface can't read footnotes from those events.